Before a planning meeting, a university research computing manager named Ingrid wants to show her colleagues, side by side, some ready-made options for restricting Claude Code, the agentic coding tool that her lab programmers use in their terminals.

The README in the `examples/settings` folder of the anthropics/claude-code GitHub repository has a comparison table that suits this purpose. It covers three example configurations:

- `settings-lax.json`
- `settings-strict.json`
- `settings-bash-sandbox.json`

Each file gets a column, and each row names a restriction, such as "Block plugin marketplaces," "Deny web fetch and search tools" or "Bash tool must run inside of sandbox." A check mark shows which files include it. Ingrid can read down a column to see what one file does. She should also pass along the README's warning that all three are community-maintained snippets which may be unsupported or incorrect.